**Counting user profiles and customers for an EFS launch**

How many user profiles will an offering need, and which of your own customers can it serve? For a builder offering Enterprise Frontier Safeguards (EFS) on Claude Platform, neither answer can be settled without the offering's classification. That classification is promptable when customers instruct Claude freely and get open-ended results, and non-promptable when the product enforces a limit on instructions, output, or both. Once you have it, the EFS rules to follow are found in the requirements for promptable and non-promptable offerings.